`abofles-cleancoder`, `abofles-compliance` and `abofles-data` are reviewers on the Verify side of the Abo Fles plugin, and each returns PASS or FAIL with evidence. Per the Claude marketplace listing, `abofles-cleancoder` (tag Clean) checks naming, duplication, dead code, function size and module boundaries, with no behaviour changes. `abofles-compliance` (tag Compliance) checks PII exposure, consent, retention and deletion, audit trail and regulatory text. `abofles-data` (tag Data) checks pipelines, metrics, joins, double counting, backfills, freshness and data contracts.